`mcp_servers`, the key that lists remote MCP servers for the Claude Office add-ins on a third-party platform, can mix authentication styles in one array. In this example, "Research" uses OAuth sign-in, "Internal tools" uses a static header, and "Public docs" uses no authentication and therefore sets `discover` to `false`.

```json
[
  { "url": "https://mcp.example.com/mcp", "label": "Research" },
  {
    "url": "https://tools.example.com/mcp",
    "label": "Internal tools",
    "headers": { "X-Api-Key": "sk-tools-xxxxx" }
  },
  { "url": "https://docs.example.com/mcp", "label": "Public docs", "discover": false }
]
```